Ben runs a nonprofit's communications and will have only his phone and a borrowed browser during a conference week. He wants to know what he loses away from his own computer. For Claude Cowork tasks running in the cloud, desktop, web, and mobile share a long list: starting, steering, and reviewing tasks; resuming a conversation begun on another device; connectors; skills and plugins; previews of files Claude creates; scheduled tasks; and projects. He can rely on all of these while traveling. The warning concerns tasks that stayed on his computer. Such a task displays a banner stating that it runs only there, and he has to keep working on it in Claude Desktop, so it's worth checking for that banner before he leaves.